# Worked example: decoding an Archive Deployment response

Calling `POST /v1/deployments/{deployment_id}/archive` on the Claude API (Managed Agents beta) yields status 200 on success, with a `BetaManagedAgentsDeployment` object describing the deployment, a configured instance of an agent. Here is an excerpt of such an object:

```json
{
  "id": "depl_011CZkZcDH3vPqd7xnEfwTai",
  "agent": {
    "id": "agent_011CZkYpogX7uDKUyvBTophP",
    "type": "agent",
    "version": 1
  },
  "environment_id": "env_011CZkZ9X2dpNyB7HsEFoRfW",
  "schedule": {
    "expression": "0 9 * * 1-5",
    "timezone": "America/Los_Angeles",
    "type": "cron",
    "last_run_at": "2026-03-16T16:00:09Z",
    "upcoming_runs_at": ["2026-03-17T16:00:00Z", "2026-03-18T16:00:00Z"]
  },
  "vault_ids": ["vlt_011CZkZDLs7fYzm1hXNPeRjv"],
  "budget": {
    "max_list_cost": { "amount": "2500", "currency": "USD" },
    "type": "limit"
  }
}
```

**Which things are bound together?** Four prefixes appear. The deployment's own ID starts with `depl_`, the agent's with `agent_`, the environment's with `env_` and the vault's with `vlt_`. The `agent` value is an object holding `id`, `type` and `version`, here version 1.

**When does the schedule fire?** Its type is `cron`, and `0 9 * * 1-5` read in `America/Los_Angeles` means 9:00 on weekday mornings. The reported `last_run_at` and the entries of `upcoming_runs_at` are written in UTC, where 16:00 on these March dates equals 9:00 in Los Angeles.

**How large is the budget?** The `budget` has type `limit`, and `max_list_cost.amount` is a string counted in cents. Dividing 2500 by 100 gives $25. Reading `"2500"` as dollars would overstate the limit a hundredfold.